A cinematic single-shot video model with a cleaner native audio mix than Seedance, but with no `@Image1`-style reference labels and no audio-continuity primitive: that is how the QuickDesign skill characterizes Sora 2 Image-to-Video. The skill lives in the anthropics/claude-plugins-community repository and files the model under this metadata:

```
slug: sora2-i2v
category: video_generate
provider: kie
status: opt-in
```

The opt-in status marks it as a model the skill reserves for particular requests.